A consultant named Tomasz keeps a catalog of Claude Code plugins that he copies between two laptops, so he called it `synced`. When he checks it, the name is refused even though it has no spaces or odd characters.

`synced` is one of the marketplace names that Claude Code reserves. Running `claude plugin validate <path>` on a marketplace gives an Error when the `name` in `marketplace.json` is `inline`, `builtin`, `skills-dir`, `synced`, or `claude-plugin-test`. For the first of these, the message is `Marketplace name "inline" is reserved for --plugin-dir session plugins`.

Tomasz also has to avoid a replacement that looks like it comes from Anthropic, because that produces a different Error: `Marketplace name impersonates an official Anthropic/Claude marketplace`. A name built from his own business, such as `tomasz-consulting-tools`, avoids both messages. He edits `name` and runs the command again.